Three marinas share one berth-booking tool that staff reach from Claude. The developer has put new signing files on the servers and is asked, "When does the old one get switched off, and who does it?"

For a Claude Enterprise MCP tunnel, retiring the old certificate authority (CA) comes after a tool call through the tunnel passes its test. That holds whether setup created the CA or you supplied your own. An Owner then finds the CA whose fingerprint matches the old one you recorded and revokes it under **Certificates** on the tunnel's page.

The order matters because revocation takes effect immediately. If one marina's install still uses the old CA, its requests fail right away, and they keep failing until an Owner adds that CA again or you replace it on that install.